Claude for Manufacturing handles systems outside its four connectors through files. A maintenance system, an MES (manufacturing execution system), or a different ERP or CAD system is named during setup and runs on scheduled file exports, such as a nightly CSV. Some vendors publish an MCP server, as Limble does, and in that case the plugin's `custom-connector` skill adds it when the user chooses.